**I went looking for the Claude Science app to download and can't find it. Did Anthropic kill it?**

The standalone Claude Science desktop app has closed, but Claude Science itself has moved into Claude. Instead of installing a separate program, you now turn Claude Science on in Claude and use it in your chats. To check whether it is already on for you, go to claude.ai/science. On a Team or Enterprise plan, ask an Owner if you can't add it. People who used the old desktop app and want their earlier work can add a copy of it to Claude at claude.ai/move-claude-science, although on Team and Enterprise plans an admin may need to allow that first.